**Looking for the new field name? None is recommended**

When a request parameter goes away, the instinct is to hunt for a renamed successor and swap it in. That search comes up empty for the three parameters that Claude API version `2026-10-21` removed: `temperature`, `top_p` and `top_k`. Anthropic's listed replacement for them is a technique. Send the request without those parameters, and let prompting carry the job of directing Claude's behavior. The migration work therefore consists of deleting fields and editing the prompt text.